**I've heard Bito got into AI developer agents back in 2023. Is that right, and what were they trying to do?**

Yes, 2023 is the year Bito launched its AI-powered developer agents, and Anthropic's case study on the company describes Bito as an early pioneer in bringing large language models into code-writing environments. Amar Goel, Bito's CEO and Co-Founder, stated the aim this way: "When we started building Bito, our main objective was to seamlessly integrate AI into software developers' everyday workflows, increasing productivity and efficiency in writing excellent, clean code." Bito builds those agents with Claude.